Live subtitles in Elif's language-practice app pile up half-finished sentences, because her code treats every piece of incoming text as complete. She needs to tell a draft from a settled line. In the Zoom Video SDK for Web, live transcription text arrives through the `caption-message` event, whose payload has `text`, `displayName`, `done` and `userId`. The `done` flag makes the distinction: `done=false` marks a partial, or interim, result, and `done=true` marks the final result. The event-handling guide of the Zoom plugin for Claude shows:

```javascript
client.on('caption-message', (payload) => {
  const { text, displayName, done, userId } = payload;
  
  // done=false means partial/interim result
  // done=true means final result
  updateTranscription(payload);
});
```

The whole payload goes to `updateTranscription`, so Elif can check `done` there and keep a line permanently only when it is true.